Support staff at a furniture retailer want a transcript viewer that colours each piece of a chat by where it came from. The first version treats every message as one string and shows function output as though the customer had typed it.

The viewer should walk the blocks inside each message. Claude API messages contain arrays of `text`, `image`, `tool_use` and `tool_result` blocks. A `tool_use` block is Claude asking for a tool to run, and a `tool_result` block carries what the tool returned.

The role narrows down what to expect. `user` messages include client content, such as the customer's question or a photo of a scratched table, and also `tool_result` blocks. `assistant` messages contain AI-generated content and `tool_use` blocks. A `user` message can mix results and text, in which case the `tool_result` blocks come first in the array.